# Case study: repeated approval prompts in Claude Code on Windows

**Situation.** A developer on Windows ran Claude Code 2.1.232 in auto mode. Ordinary Bash commands of this shape kept stopping for manual approval:

```bash
cd <dir> && <command> > file
```

**Diagnosis.** The repeated stops were a regression in 2.1.232, and Claude Code 2.1.233 (August 14, 2026) fixed it. That release also reverted two Bash permission changes from 2.1.232: the one for Cygwin-style symlinks on Windows and the one for input redirections (`< file`). The release notes said that a narrower version would return in a later release.

**Action.** The developer confirmed the version with `claude --version` and moved to 2.1.234 (August 17, 2026), which brought two more relevant changes.

The first concerned permission rules. Version 2.1.234 let `/permissions` open while Claude is working, and a rule changed there applies to the rest of the current turn. It also permitted `/add-dir <path>` mid-work, and in the fullscreen TUI the `/config`, `/help`, `/theme`, `/advisor`, `/autocompact` and `/add-dir` dialogs began opening mid-turn.

The second was a security hardening. Windows NT-namespace paths (`\??\`) began being rejected in CLAUDE.md includes, file uploads, remote file reads, workflow scripts and session restore. The goal was to protect the remaining pre-approval file accesses against the NTLM credential-leak vector.

**Distinction.** The 2.1.233 revert undid permission changes for Bash commands. The 2.1.234 path rejection concerned five kinds of file access, and a `\??\` path refused there is the intended result rather than a regression.